"How many orders shipped yesterday?" asks the owner of an online pottery shop. The shop's chat helper learns about the analytics database only after that first message, and its developer assumes that a late tool will need separate response handling.

It needs none. With the beta header `inline-tools-2026-09-15`, Claude Platform's Messages API accepts a `role: "system"` message holding a `tool_addition` block that wraps a full `tool_definition`. From that position on, the model can call the tool just as it calls one declared in `tools`. In a `claude-opus-5-6` request that defines `db_query` after the first user turn, `content` can include:

```json
{
  "type": "tool_use",
  "id": "toolu_01A09q90qw90lq917835lq9",
  "name": "db_query",
  "input": {"sql": "SELECT COUNT(*) FROM orders WHERE shipped_at::date = CURRENT_DATE - 1"}
}
```

The usual Python SDK loop picks it up:

```python
for block in response.content:
    if block.type == "tool_use":
        print(block.name, block.input)
```